The + > Design system option in Claude's message box chooses which design system, the setup that carries a brand's fonts and colors, is used for a particular Claude Slides deck. Use it when you want something other than the default for that deck. Make the selection before you send the request for the deck.